**`client.beta.memoryStores.retrieve` and `update` (Anthropic TypeScript SDK, beta)**

The `retrieve` and `update` methods on `client.beta.memoryStores` act on one memory store, identified by the `memoryStoreID` passed as the first argument. `retrieve` sends GET /v1/memory_stores/{memory_store_id}. `update` uses the identical path with the POST verb, not PUT or PATCH. Each of these beta methods of the Anthropic TypeScript SDK returns a `BetaManagedAgentsMemoryStore`. In the snippet, `client` is the SDK client and `params` holds the request parameters.

```ts
client.beta.memoryStores.retrieve(memoryStoreID, { ...params }); // GET
client.beta.memoryStores.update(memoryStoreID, { ...params });   // POST
```